**What does "upstream" mean in MCP tunnels on Claude Platform, and how are several servers told apart?**

An upstream MCP server is an MCP server running in your private network that the tunnel's proxy routes requests to. The proxy is Anthropic's routing container, which you run inside that same network. "Routed MCP server" and "tunneled MCP server" mean the same thing as upstream.

Each upstream is exposed as one subdomain under your tunnel domain. The proxy routes by hostname, so the subdomain in a request determines which server receives it. Three upstream MCP servers, for example, would have three subdomains under the tunnel domain. MCP tunnels are a research preview feature.